`"onFailure": "block"` is a setting on a Claude Code command hook, an entry that runs a script before Claude acts. With it, Claude Code blocks the action if the script can't start or times out. The `onFailure` key needs Claude Code 2.1.295 or later.

```json
{ "type": "command",
  "command": "${CLAUDE_PROJECT_DIR}/.claude/hooks/release-gate.sh",
  "args": [],
  "onFailure": "block" }
```

One consequence is platform-specific: a bash release-gate script like this one can't start on Windows outside WSL, so every release is blocked there.